**Design note: where a legal team's standards live in Claude Cowork**

A team producing research memos in Claude Cowork can record its practices in several places, and each one does a different job.

*The practice profile.* Teams using the Litigation Legal plugin can run `/cold-start-interview`, the plugin's house cold-start. It follows different branches for in-house counsel, firm associates and solo practitioners, and for plaintiff, defense or both sides. It captures risk calibration, landscape and house style, then writes the practice profile.

*The project.* The working folder is the local folder that Claude reads from and writes memos to. Saving it as a project in the Claude desktop app leaves the memo format, instructions and memory in place for the next research question.

*The custom skill.* After a memo has been run, the workflow itself can be saved:

```
Make what we've done in this task so far into a skill called /research-memo, with my house format, citation style, and jurisdictions built in.
```

Sharing `/research-memo` with teammates gives the requester a consistent first draft no matter who handles the request.

*The scheduled task.* To run that skill on new requests, ask Claude to set up a scheduled task or open **Scheduled** in the sidebar:

```
Set up a scheduled task for weekdays at 9am: check Research/Intake for new requests and run /research-memo on each one, saving the memo to a subfolder named for the question.
```

The scheduled task calls `/research-memo` by name, so the skill is saved first.